**Feature parity and day-one access through AWS**

Full feature parity and day-one access to new model capabilities were what one company said it gained by reaching the canonical Anthropic API with AWS serving as the access layer. Its support experience, by the same account, "felt like one team across both companies, not two separate relationships." Chief Architect Avinash Vishwakarma made these statements about Claude Platform on AWS in a quote that Anthropic published.